A request that retrieves a federation rule from the Claude API can carry a version string, such as `2026-10-21`, and an array of AnthropicBeta values, and neither one is required. Each travels in its own header on the beta Get Federation Rule call, which still needs an `org:admin` OAuth access token instead of an Admin API key. The string goes in the optional `anthropic-version` header, and the array goes in the optional `anthropic-beta` header.